A logistics company runs a freight-routing agent on its own Kubernetes cluster, and an engineer has been searching the server's disk for a log file to ship to the operations team. With self-hosted Claude Managed Agents, where you run the server, its database, and the sandboxes, that search finds nothing, because the server writes its log to standard error. Under Docker, Kubernetes, or a service manager, that system collects the log from standard error, so the engineer should read it there.

If the team wants the lines in its OpenTelemetry collector as well, it sets this environment variable for the server:

```
OTEL_LOGS_EXPORTER=otlp
```

The server then also sends its log lines to the collector. Those lines can identify people, so the team should know who can read what the collector receives.